**What does prompt caching cost on Claude Haiku 5.5?**

*I'm new to caching. I see there are writes, reads, and two durations. What do I pay for each on Haiku 5.5?*

A cache write stores prompt content, and a cache read reuses it. Writes come in 5-minute and 1-hour versions. On Claude Haiku 5.5, each rate depends on the length of the prompt and is quoted per MTok (million tokens):

| Operation | Prompts up to 100,000 tokens | Prompts over 100,000 tokens |
| :-- | :-- | :-- |
| 5-minute cache write | $0.125 | $0.625 |
| 1-hour cache write | $0.20 | $1 |
| Cache read | $0.01 | $0.05 |

These numbers are specific to Claude Haiku 5.5. Cache read pricing differs by model, so don't apply them to another Claude model.